**Bringing a repository's plugins into an organization for Claude Tag**

Before Claude Tag can use plugins stored in a skills repository, an admin registers that repository as a plugin marketplace. If it's hosted on github.com, the organization needs the GitHub connector enabled first. The starting point depends on the settings layout. Where **Policy** appears as a separate page, the path is **Plugins**, then **Add plugins**; otherwise it is **Organization settings > Plugins & skills**, then **Add**. Both menus offer **Sync from GitHub**. The admin chooses it, picks the repository, confirms that **Sync automatically** is on, and finishes with **Create**.